`kind` and `group` are string fields on each row of `SDKUsageReport.rate_limits.limits`, the plan usage meters in the TypeScript Agent SDK's structured `/usage` report. `kind` is the server's meter kind, with values such as `session`, `weekly_all` or `weekly_scoped`. An application classifies a row on `kind` and never on a label. `group` is the server's row group, for example `session` or `weekly`, and rows render grouped under it in the order the server gave. The `SDKUsageReport` type is experimental and requires Agent SDK v0.3.273 or later.